A dedicated `pause_turn` resume block is a piece of manual-loop code that appends a paused Claude API response to `messages` and resends the request. (`pause_turn` is the stop reason returned when the server-side tool loop reaches its iteration limit.) Its place is immediately after every request, ahead of any other `stop_reason` check. A loop that already appends paused responses and sends the request again can do without the block, but its resumes still need a cap.